In a chemistry tutoring product, Claude was writing a long lab guide when it paused mid-paragraph. The follow-up request began repeating that unfinished paragraph and then ended in a refusal. The developer assumed that a refused call is free and was about to record zero cost.

Under Resumable Messages, the beta feature that continues a paused turn, this call is billable. A resuming request replays the incomplete block, which is the block left unfinished at the pause. If the refusal comes after the API has begun that replay, the developer pays for the request's input and for any new output.

The applicable rates are those for a refusal partway through the response. The refusal category makes no difference here, so the product's accounting code should not branch on it for this case.